**Claude Enterprise, Team, and the sign-up dialog box**

Claude Enterprise organizations don't get the **Continue with Claude** dialog box of beta connector sign-up, with one exception: the connector's test page can display it for Enterprise accounts. Team organizations work differently. The person adding a connector for the whole Team sees no dialog box, while members see it the first time they connect. It is also absent wherever an admin manages how members sign in to the connector.